# Pre-launch checklist for an agent that calls an API with a vaulted key

Run through these items before starting a Claude Managed Agents session that relies on an `environment_variable` vault credential. This credential type gives the sandbox an opaque placeholder, and the real secret is inserted at egress, after the request has left the sandbox. It is unavailable on self-hosted sandboxes.

1. **List the hosts that may receive the key.** Set the credential's `networking` to `{"type": "limited", "allowed_hosts": [...]}`. This form is strongly recommended because no unauthorized host can ever be sent the key. Reserve `{"type": "unrestricted"}` for cases where you cannot enumerate the domains in advance.

2. **Open the same domains in the environment.** The credential's list grants use of the secret, not network access. The environment must be `unrestricted` or carry each host in its own `allowed_hosts`. A gap in either layer breaks the request.

3. **Find out where the credential was created.** One made in the Console substitutes into headers only by default, whereas an API create that omits `injection_location` covers headers and body. If your client puts the key in a form or JSON field, a default Console credential lets the placeholder through literally, and the service answers with its own authentication error. Tick body injection in the Console form, or `POST` the credential with:

   ```json
   {"injection_location": {"body": true}}
   ```

4. **Check whether the client inspects the key locally.** A CLI that insists the key start with `sk-` reads the placeholder, since nothing is substituted inside the sandbox. It may quit at startup without making a single network call.

5. **Attach the vault at session creation** through `vault_ids`; a session update cannot set it.